The Evernote MCP server is the component behind the Evernote plugin in the Claude marketplace. According to the plugin's listing, it connects a user's Evernote account to their AI tools, so those tools can work from the notes, documents and files the user has already collected. The listing names three kinds of work: searching across years of captured material, editing and organizing what is there, and filing new work straight back into the user's notebooks.